**`"display": "summarized"` in the thinking parameter**

Setting `"display": "summarized"` with adaptive thinking on Claude Sonnet 5.5 makes thinking blocks return a readable summary of the reasoning in `block.thinking`, along with a `signature`. The default on this model is `"omitted"`, which returns thinking blocks with empty text. In the Claude Cookbook's multi-tool example, the thinking block before the tool calls and the one after the tool results each had a signature.

```python
# Anthropic Python SDK
response = client.messages.create(
    model="claude-sonnet-5-5",
    max_tokens=16000,
    thinking={"type": "adaptive", "display": "summarized"},
    output_config={"effort": "xhigh"},
    tools=tools,
    messages=full_conversation,
)
```